Over-the-air (OTA) updates to an Expo app's JavaScript and assets can go through the paid EAS Update service, using `expo-updates` and EAS CLI. When a developer is setting up OTA updates or running `eas update:configure`, the matching skill in the Claude marketplace's Expo plugin is `eas-update`.